**Litmus MCP and credential handling**

Litmus MCP is a Claude marketplace extension that bridges Claude Desktop to a Litmus MCP Server for access to Litmus Edge industrial devices. Its listing makes two statements about the user's credentials. The first concerns storage: they are kept in the operating system keychain. The second concerns transmission: they are sent only to the Litmus MCP Server, which the user runs on their own network.